How early should the memory refresh start so that a fish market's ordering agent has tidy notes before the 5 a.m. rush? The developer, who works in Go, tested with four transcripts and plans to send eighty.

The refresh is a dream in Claude Managed Agents (research preview on the Claude API): an asynchronous job that reads a memory store and 1 to 100 past sessions and produces a new store. Dreams typically take minutes to a few hours, and the number of input transcripts drives the duration. The four-transcript test is therefore a poor guide to the eighty-transcript run, and starting the evening before leaves room for the long end of that range.

To see progress overnight, poll the dream by ID. While its status is `running`, `Usage` (the Go and C# name for `usage`) updates as the work progresses.